An inventory spreadsheet at a craft brewery group has a blank cell. The developer filling it in needs the chart name of the early-access install that has connected Claude to the brewing schedule since the team first tried it.

That install came from the research preview of MCP tunnels, whose Helm chart, chart 2, is named `mcp-tunnel`. This is the value for the cell.

The same string is the default install name, which matters when a Claude Enterprise tunnel marked "This is a beta tunnel" is replaced. The new install runs next to the old one and uses `mcp-tunnel-3` in place of `mcp-tunnel` in each step and command, with its files in their own directory. When the old install is later stopped, a removal command that names `mcp-tunnel-3` or runs in its directory acts on the new install.